**Minimal Python to start an agent working, self-hosted**

*I have an agent ID and an environment ID on a self-hosted Claude Managed Agents server. Shortest way to get it going?*

With `ANTHROPIC_BASE_URL` and `ANTHROPIC_API_KEY` set for your server, one Python SDK request creates the session and delivers its first message through `initial_events`:

```python
import os

from anthropic import Anthropic

client = Anthropic()

session = client.beta.sessions.create(
    agent=os.environ["AGENT_ID"],
    environment_id=os.environ["ENVIRONMENT_ID"],
    initial_events=[
        {
            "type": "user.message",
            "content": [
                {"type": "text", "text": "Count the files in the working directory."}
            ],
        },
    ],
)
print(session.id)
```

The response holds the session's ID, which begins with `sesn_`. The agent starts work at once. When it uses a built-in tool such as `bash`, that tool runs on a worker that serves the environment you named.